**Q: I'm writing retry logic for bucket activation in the Admin API. Some errors carry no code at all. Which of those are worth retrying?**

Go by HTTP status. For External Storage (customer-owned storage for Enterprise Frontier Safeguards, beta), a 503 with no `error.details.error_code` means Anthropic couldn't run its check. Try again in a few minutes, and tell your Anthropic account team if it keeps happening. This applies to activate, and for Amazon S3 to attach as well.

A 400 with no `error.details.error_code` on activate is a refusal of your bucket's details: the AWS account ID, bucket name, or region for Amazon S3, or the region, project number, or bucket name for Google Cloud Storage. Surface its `message`, which says what to do.